**Project chats and threads that keep reading each other**

After an administrator restricts access between chats and tasks in Claude Desktop on third-party (3P), some reading inside a project can continue. From the project chat, Claude still sees what the project's threads contain, a thread being a project task started for one piece of work. Starting with version 20.12914.0, reading runs the other way too: from a thread, Claude reaches the project chat and the other threads of that chat. This is the expected result when the name in `disabledBuiltinTools` is `mcp__session_info__conversation_search`.